Running a Claude-powered Swift app in the Simulator rules out App Attest, the authentication option for shipping without a back end, because it doesn't function there. For development without it, get a Developer API key from the Claude Console, scoped to one workspace. Release is different: a shipping app needs App Attest or a proxy on your own back end. Both rules apply to Claude for Foundation Models, the beta package connecting Claude to Apple's Foundation Models framework.